**An empty EFS status says nothing about a decline**

To tell whether Anthropic declined a customer for Enterprise Frontier Safeguards (EFS), look for `rejected`, the value that a decline normally takes on a user profile marked as eligible. An empty status answers the question neither way. It appears when the customer has no eligibility mark or when the platform's organization isn't set up for programs. SDKs show it as `null`, `None` (Python, Rust), `nil` (Ruby) or `Optional.empty()` (Java). The field to read is `programs.efs`, written `Programs.Efs` in C# and Go.